**Q:** I wrote a Claude Code rule with `example.*` so that sandboxed commands could reach every ending of that domain. A wildcard works anywhere in the name, right?

**A:** Don't count on it. Claude Code's Bash sandbox can ignore a wildcard that comes later in the name, and `example.*` is that kind of pattern. Two forms are meant for naming a domain in a permission rule that applies to sandboxed shell commands: an exact host such as `example.com`, and a subdomain wildcard such as `*.example.com`. In `WebFetch(domain:host)` allow and deny rules, they look like this:

```
WebFetch(domain:example.com)
WebFetch(domain:*.example.com)
```

Replace your `example.*` rule with rules that name each host exactly, and use the leading `*.` form when you want to cover subdomains.